`scope_id=session.id` is the Files API argument that retrieves the deliverables of a Claude Managed Agents (beta) outcome, a goal that a grader checks against a rubric. It is used once the session is idle. Outcomes have no retrieval mechanism of their own: this is how ordinary session outputs are fetched too. To accept `scope_id`, the `files.list` call needs the `managed-agents-2026-04-01` header.